**Q: I'm new to running a pipeline. How would the small-business plugin know that a deal's expected closing date is out of date?**

It compares the date on the deal with what was said most recently. The close-date check in `crm-autopilot`, a skill in Anthropic's small-business plugin, flags a deal when the latest email or meeting references a revised timeline that conflicts with HubSpot's `closedate` field. Phrases such as "pushing to Q3," "we'll sign by end of month," or "delayed until next quarter" serve as evidence. The skill then tells Claude to propose an updated date, shown as current → proposed. As with the rest of the cleanup, the new date is written only if you approve it.